# Five mistaken beliefs about customer-owned storage

Customer-owned storage is the Enterprise Frontier Safeguards (EFS) feature, in beta, that places a workspace's Sealed Safety Data in a bucket you own, such as one in Amazon S3. Each belief below is wrong.

**"The Console says Active, so data is flowing."** **Active** can appear under **Storage destinations** in the Claude Console before the workspace's change takes effect. It's no evidence that objects are reaching the bucket.

**"From the moment I save, nothing goes to Anthropic's storage."** While the change is pending, new objects might be absent from your bucket, and the workspace's Sealed Safety Data might go to Anthropic-managed storage. On Claude Platform there's one exception. For an existing workspace on Legacy Zero Data Retention (ZDR) that receives its first bucket, Anthropic keeps no more data in the interim than Legacy ZDR allowed.

**"After switching buckets, I can remove the old one."** A move to a different bucket, or off EFS, is delayed too. When you move between two Amazon S3 buckets in a single save or request, the old bucket can keep receiving new Sealed Safety Data for a while. Leave it in place, along with Anthropic's access to it. Such a move doesn't by itself route new data to Anthropic-managed storage.

**"An error from Create Workspace means no workspace exists."** When you create a workspace through the Admin API with a bucket attached, `workspace_created_incomplete` reports that the workspace does exist. Don't resend that request.

**"There's no way to make a bucket mandatory."** An organization can set a policy for new workspaces that makes customer-owned storage a requirement for every new workspace that keeps Sealed Safety Data.